**The API resizes large images anyway, so sending full-resolution screenshots for computer use should be fine, shouldn't it?**

The README for the Anthropic Computer Use Demo advises otherwise. It does not recommend sending screenshots in resolutions above XGA/WXGA, in order to avoid issues related to image resizing. On leaving the job to the API, it states: "Relying on the image resizing behavior in the API will result in lower model accuracy and slower performance than implementing scaling in your tools directly." The scaling therefore belongs in your own tools, before the screenshot is sent. For people implementing computer use themselves, the README recommends XGA resolution, which is 1024x768.